The `post-session` hook, which runs after the Claude Code child exits and before workspace teardown, is the only chance to save uncommitted work on a Claude Code self-hosted runner. Uncommitted tracked changes don't survive under either capacity setting. At `--capacity` above one, the runner deletes per-session worktrees right after the hook returns. At `--capacity 1`, the reused canonical clone is hard-reset or cloned again when the next session starts. Self-hosted environments are in public beta on Team and Enterprise plans.